The `settings` input of the Claude Code Base Action (`anthropics/claude-code-base-action`, a GitHub Action that runs Claude Code inside GitHub Actions workflows) carries Claude Code settings. It accepts two forms. The value can be a path to a JSON settings file, or it can be the JSON itself, written inline as a string in the workflow step. The file form looks like this:

```yaml
- name: Run Claude Code with settings file
  uses: anthropics/claude-code-base-action@beta
  with:
    prompt: "Your prompt here"
    settings: "path/to/settings.json"
    claude_args: '--allowedTools "Bash(git:*),Read,Glob,Grep"'
    anthropic_api_key: ${{ secrets.ANTHROPIC_API_KEY }}
```